**`invalid_redirect_uri` when connecting Asana to Claude Code. Fix? And am I stuck with port 8080?**

For the Asana plugin, check two values. The redirect URL registered in your Asana OAuth app must be exactly `http://localhost:8080/callback`, and the `--callback-port` flag that you passed to `claude mcp add` must be `8080`. You are not limited to that port, though. If you choose a different one for `--callback-port`, register `http://localhost:<PORT>/callback` in the Asana app, with your chosen number in place of `<PORT>`, so that the redirect URL and the flag match.